# Pre-launch checklist for an agent that uses prompt caching

Prompt caching on the Claude API works only when the beginning of a prompt is byte-for-byte identical to a recent request. Each item below pairs a check with the `cache_miss_reason` type that cache diagnostics, the request-comparison feature, returns when the check fails.

- [ ] **One model per conversation.** Confirm that no router, A/B test or fallback swaps the `model` between turns. The cache belongs to a single model, and a swap is reported as `model_changed`.

- [ ] **A constant system prompt.** Search the prompt template for timestamps, request IDs and similar per-request values. They cause `system_changed`. Move them into the new `user` message and leave the `system` text byte-stable.

- [ ] **A fixed tool list.** Send every tool on every turn, in the same order. Adding, removing or reordering entries in `tools` gives `tools_changed`.

- [ ] **Deterministic schemas.** Serialize each tool's `input_schema` JSON the same way each time, for example with sorted keys. Non-deterministic serialization also leads to `tools_changed`.

- [ ] **Steady request parameters.** Keep `tool_choice`, `thinking`, `context_management`, `output_config`, `output_format` and the set of active `anthropic-beta` headers unchanged for the lifetime of the cached conversation. When `model`, `system` and `tools` match but one of these differs, the type is `unavailable`, which does not name the parameter that moved.

- [ ] **A plan for `unavailable`.** The request itself was processed normally; only the diagnostic information is missing. Very long conversations can return this type too, when the divergence lies beyond the comparison horizon. If it persists, work through the manual troubleshooting checks for prompt caching.